**Q: My migration was pitched as a savings project. What result would tell me that framing is wrong?**

A fully failed top row. The staircase walk over Claude model tier × effort enters at the highest cost-plausible new-generation tier at low effort, and that entry doubles as a regime test. If every cell in that top row misses your pre-registered quality floor, the eval sits at or above the models' capability frontier. In that regime an upgrade is a quality story rather than a cost story. Stop searching for savings at that point, and report plainly to whoever asked for the migration that this is what the eval showed.